**Thinking from both sides of a handover**

A Claude API request that carries thinking from before a model handover and thinking from after it is rejected if the handover marker is gone or sits somewhere new. The API checks the surrounding thinking against the location of that marker. So an application that saves and rebuilds assistant turns under the server-side fallback beta has to preserve each `fallback` block exactly where the response put it.